Playground is the place in Anthropic's Claude Console where a user can try a model or an API feature before writing any code. The tool was previously called Workbench. For this kind of trial it supports every Messages API parameter and includes templates for features like code execution and web search, according to Anthropic's changelog entry for API accounts.